**I only see Helm and Docker Compose options for most MCP tunnel settings. Which do I follow for an install managed by Argo CD?**

Follow Helm. An install of the Claude Enterprise MCP tunnel stack deployed with Argo CD, or with `kubectl apply`, is configured by the Helm instructions. The exception is any place where the documentation names your tool, in which case those tool-specific instructions apply. For example, `mcp-proxy` fields go under `gateway.config` in `values.yaml`, as they do on Helm.

Whichever tool you use, editing a setting on a running install is only the first step. You then have to apply the change to put the new setting in use.